A personal key or a service account key can serve as an Admin API credential on Claude Platform when it is scoped to the organization. Send it in the `x-api-key` header or in the `authorization: Bearer` header. What the key may do is set by its linked account, whose permissions it has. It can't reach the service-account, federation-issuer or federation-rule endpoints, and by default it can't perform sensitive actions in a Claude Console organization, because those accept only an `org:admin` access token.